"Prompt engineering techniques" is the third module of the Claude Academy course "Claude on Google Cloud". It begins with a lesson called "Prompt engineering" and then teaches four techniques: being clear and direct, being specific, giving prompts structure with XML tags, and providing examples. The module ends with a 5-minute quiz, which is Quiz 3 of 9 in the course.